# Troubleshooting: a subagent's output is missing from the session stream

**Applies to:** multiagent sessions in Claude Managed Agents (beta, header `managed-agents-2026-04-01`), Python SDK.

**Symptom.** The client reads `/v1/sessions/{session_id}/events/stream` with `event_deltas[]`, the parameter that previews text while the model generates it. Subagents start and stop, but none of their text previews arrive, and most of their activity is not visible.

**Cause.** The session-level stream is the primary thread, a condensed view to which critical events are proxied. Each agent's reasoning and tool calls live in its own session thread. Previews are scoped to the connection too: a connection previews only the thread it reads, so previews from a child thread never reach the session-level stream.

**Fix.** Open the subagent's own stream at `/v1/sessions/{session_id}/threads/{thread_id}/stream`. It accepts the same `event_deltas[]` parameter, which gives you a live preview of that subagent. To print the text of its `agent.message` events until it goes idle:

```python
with client.beta.sessions.threads.events.stream(
    thread.id,
    session_id=session.id,
) as stream:
    for event in stream:
        match event.type:
            case "agent.message":
                for block in event.content:
                    if block.type == "text":
                        print(block.text, end="")
            case "session.thread_status_idle":
                break
```

**If the beginning is still missing.** A thread's stream does not replay events from before you connected. Listing the thread's events recovers them, but order matters. For a thread created by a workflow run, the list can be empty right after `session.thread_created`, since the server writes the first event later. Connect to the stream first, list the events second, and ignore any streamed event whose `id` was already in the list.